When a workload needs a service account key for the Claude API, only one role can create it. The same role is one of two, along with organization developer, that can create organization-scoped personal keys. It also comes with Workspace Admin in every workspace, which covers legacy workspace keys and personal keys scoped to a single workspace. The role with this full reach over Developer API key types is organization admin.